A graduate student writes a Windows console program to join lab video sessions. It prints that the join started, then sits silent: no "joined" event, no user events, no errors.

His program never processes Windows messages. The Zoom plugin's session join example for the Zoom Video SDK on Windows (anthropics/knowledge-work-plugins) states that a Windows message loop is mandatory, because without it the SDK's callbacks never fire. The loop runs until the exit flag `g_exit` is set. On each pass it removes pending messages with `PeekMessage`, hands each one to `TranslateMessage` and `DispatchMessage`, and then pauses briefly to avoid busy-waiting.

```cpp
// This is NOT optional!
while (!g_exit) {
    MSG msg;
    while (PeekMessage(&msg, NULL, 0, 0, PM_REMOVE)) {
        TranslateMessage(&msg);
        DispatchMessage(&msg);
    }
    Sleep(10);
}
```

The example runs its loop after joining the session.